A museum's web developer has two jobs this month: add a visitor chat window whose replies appear as they are written, and move an older Claude-powered exhibit tool to a newer model. She wants coding help that follows today's API patterns.

Both are typical tasks for the `claude-api` skill, an open-source Agent Skill bundled with Claude Code that supplies Claude with up-to-date API and SDK reference material. For the chat window she writes:

```text
Build a streaming chat UI with the Claude API in TypeScript
```

For the older tool, in its repository:

```text
/claude-api migrate this code base to the latest Claude Opus model and re-tune effort
```

Either way, the skill loads the documentation relevant to the project's language and guides Claude through the implementation with current API patterns and best practices.